**Concepts and concept schemes in Contentful MCP: supported?**

Yes, both show up among the tools listed for the Contentful MCP plugin in the Claude marketplace. Concepts are handled by `create_concept` and `delete_concept`. Concept schemes have their own pair, `create_concept_scheme` and `delete_concept_scheme`. The names are close, so watch for the `_scheme` suffix when reviewing permissions. As with the plugin's other tools, a space administrator can turn each of them on or off in the Contentful Remote MCP App, which governs what AI clients may use.